For a coding assistant on `claude-opus-5-6` with the agent toolset enabled but web fetching and web search switched off, Claude Managed Agents needs one creation call. The tool defaults use the `auto` permission policy, and two per-tool entries turn off `web_fetch` and `web_search`. In the TypeScript SDK the method is `client.beta.agents.create`:

```typescript
const agent = await client.beta.agents.create({
  name: "Coding Assistant",
  model: "claude-opus-5-6",
  tools: [{
    type: "agent_toolset_20260401",
    default_config: { enabled: true, permission_policy: { type: "auto" } },
    configs: [{ name: "web_fetch", enabled: false }, { name: "web_search", enabled: false }],
  }],
});
```